Claude sees which file you have open by default when you use the Claude Code extension in VS Code. You can stop the open file's path from being sent automatically, but a message that includes text selected in that file still brings the file in. The VS Code setting to turn off is Attach Open File, identified as `claudeCode.attachOpenFile`.